**Q: `claude plugin eval` gives me `invalid case.yaml` mentioning `graders`. I only wrote a prompt so far and planned to add checks later. Isn't that allowed?**

No, graders are required. In a Claude Code plugin eval suite, a case without at least one grader fails to load, and the error you get is `invalid case.yaml` naming `graders`. A grader is a pass/fail check on what Claude produced, such as a regex over the reply, whether a certain tool was called, or a rubric judged by a second model. Add one as a file at `graders/<name>.md` in the case directory, with its type and options in the frontmatter and any rubric in the body.